**Q: I run a small research team and I'm new to Claude. Do we have to design finance agents from scratch, or has Anthropic built something we can start from?**

You can start from a template. Anthropic has shipped ten pre-built agent reference architectures for financial services work. A reference architecture here is a template that packages the skills (reusable, encoded workflows for specific tasks), tools, and data connections that one specific workflow needs. Your firm then customizes the template in three areas: its own modeling standards, its data sources, and its review steps. Examples include Pitch builder, Earnings reviewer, KYC screener, and Month-end closer. Anthropic describes these templates in its guide to Claude for the financial industry.